**Finding out how an uploaded file is labeled in Purview**

Organizations that want to know which Microsoft Purview sensitivity label a file carried when it was uploaded to Claude gained a way to retrieve it on Dec 9, 2026. On that date Anthropic said in the Claude changelog that these labels, such as Confidential, are available in beta, and only to Claude Enterprise organizations that are eligible. The interface that returns them is the Compliance API.